**Signal ranking and the top K cases**

Signal ranking selects which cases to keep when an eval for a Claude-powered app is trimmed. Using results from the pilot, the first trial run, order the cases by signal: score variance across reps (repeated runs of a case), distance from the median, and judge disagreement. Keep the top K. Cases that always pass or always fail tell you nothing from round to round of iteration.